The Analytics dashboard in claude.ai, at claude.ai/analytics/activity, shows engagement and adoption data inside the product, as an alternative to retrieving it programmatically with the Claude Enterprise Analytics API. The Compliance API serves a different purpose from the analytics APIs: governance and auditing. It is the choice for individual user actions, raw activity events, and conversation content.